**Q: We put together a plugin marketplace and I'm nervous about hooking it up. Can I do a dry run first to see if claude.ai would accept it?**

Yes. The Claude API's beta Organization endpoints include two validation calls, and both report whether a plugin marketplace would synchronize into claude.ai without connecting it or storing it. Which one to call depends on where the marketplace lives:

```
POST /v1/organizations/plugin_marketplaces/validate_repository
POST /v1/organizations/plugin_marketplaces/validate_archive
```

Use `validate_repository` when the marketplace is held in a public GitHub repository. Choose `validate_archive` when you upload a `.zip` of the marketplace directory. In both cases the call is only a check, so the marketplace remains unconnected and unstored afterward.